# Troubleshooting: the first turns show only memory tool calls

**Applies to:** Python agents that use Claude's memory tool (`memory_20250818`, a client-side store of files under `/memories`) inside a turn-limited loop such as `run_conversation_loop` from the Claude Cookbook tutorial "Memory & context management with Claude Sonnet 4.6" (May 22, 2025).

**Symptom.** You start a new code review session and see several turns of tool activity with no review text.

**Setup that produces it.** The tutorial begins its second session with a fresh `messages` list containing just the new review request, and it supplies the memory handler once more:

```python
response = run_conversation_loop(
    client=client,
    model=MODEL,
    messages=messages,
    memory_handler=memory,
    system="You are a code reviewer.",
    max_tokens=2048,
    max_turns=5,
    verbose=True,
)
```

**Cause.** Memory operations take up turns of the conversation loop. In the tutorial's run with Claude Sonnet 4.6, three of the five turns were memory tool calls and nothing else: two `view` calls, then one `str_replace`. The review appeared on turn 4, and the corrected code followed on turn 5.

**What to check.**

- Look at the result of each call. A successful `str_replace /memories/review.md`, the command that updates an existing memory file, returns "File /memories/review.md has been edited successfully".
- Expect an edit to a file from an earlier conversation. Claude Sonnet 4.6 edited `/memories/review.md` in the first session and kept editing that same file in the second.
- Count memory calls when choosing `max_turns`. The tutorial's value of 5 was fully used in that run, and three turns would have covered only the memory calls.